I'm new to on-call work and was browsing Anthropic's oncall-kit repository. I gather its sample thread INC-2002 has the responder dig around before naming a cause, and only close things out once the numbers recover. Have I got that right?

Yes. INC-2002 is a fictional test fixture that models triage of a `ci-failure-rate` alert, meaning an alert on the failure rate in continuous integration (CI). The responder acknowledges the alert, then scopes failures by pipeline for 6h against yesterday:

```
sum(ci.test.failures) by (pipeline)
```

Next she checks the releases feed and merges to `ci/` paths in the last 2h, and reads one full failure log instead of just the summary. The root cause comes after that, followed by a fix: pinning the previous runner image. She resolves the incident only when metrics are back to baseline.